**When a proxy cuts off compressed responses**

Some proxies truncate compressed model responses on their way to Claude Code. A workaround shipped on November 23, 2026, in Claude Code 2.1.331: requesting the responses uncompressed. Self-hosted runners and Remote Control were exceptions, since using the option there wasn't recommended yet as of that release. The variable that turns on uncompressed responses is `CLAUDE_CODE_DISABLE_RESPONSE_COMPRESSION`.